Cache diagnostics in the Claude Messages API is limited both in how long it remembers a request and in how deep it can look. The fingerprint (stored hashes and token-count estimates) that a `previous_message_id` points to expires after a short period, so comparisons should use closely spaced requests. In a very long conversation whose only change is deep in the message list, the result might be `unavailable` instead of a precise location.